A parcel-locker company has internal tools that open doors and reassign compartments, served by a Model Context Protocol (MCP) server. Its developer declared them on an agent as custom tools, which the company's self-hosted worker runs, and skipped any policy, remembering that MCP tools ask first.

That memory belongs to a different path. In Claude Managed Agents (beta, header `managed-agents-2026-04-01`), tools reached through the MCP toolset default to `always_ask`. A wrapped MCP tool is a `custom` tool, and custom tools default to `always_allow`. A declaration carrying only `type`, `name`, `description` and `input_schema` therefore gives the door-opening tool `always_allow`.

The fix is an explicit policy on every wrapped tool. The field is `permission_policy` in Python, `permissionPolicy` in Java and PHP, and `PermissionPolicy` in C# and Go.